Merchkit is a plugin listed in the Claude marketplace. Its listing describes it as an "AI-Native Product Catalog (PIM / PXM / Product Feed / Agentic Commerce Optimization)" and says the product is built for agentic commerce. According to the listing, connecting Merchkit to Claude lets users work on their live catalog in conversation, with no exports, no spreadsheets and no switching between tabs.